Two products at a construction-estimating company need the same late instruction: "Quote all lumber in metric units from now on." One is a chat panel calling `claude-opus-5-6` through the Messages API. The other is a bid-preparation agent on Managed Agents. The developer hopes to write a single helper for both.

The helper needs two branches, because mid-conversation system messages are sent differently in each product.

- **Messages API:** add a message whose `role` is `"system"` to the `messages` array, at the point where the instruction should start to apply.
- **Managed Agents:** send a `system.message` event. It governs the turn it arrives in and all the turns after it.

Updating the bid agent's own `system` field is no shortcut, since that field cannot change while a Managed Agents session is running.